**An MDM profile with keys beyond app-behavior keys**

Any key other than app-behavior keys in a device's MDM (mobile device management) profile makes Claude Desktop on third-party (3P) use the profile's configuration instead of the Enterprise Admin Console's. This lasts until the device's user moves it to the console's configuration by signing in, which requires Claude Desktop 2.37337.0 or later. A key that restricts the deployment mode is a separate case: with one in the profile, the app ignores the console.